**`notifications/tools/list_changed` in MCP**

`notifications/tools/list_changed` is the message a Model Context Protocol (MCP) server uses to announce that its set of available tools is different from before. Under specification version 2026-07-28, a server that declared the `listChanged` capability SHOULD send it whenever the tool list changes. The recipients are the clients that have opened a `subscriptions/listen` stream with `toolsListChanged: true`. The capability is declared inside the server's `tools` capability:

```json
{
  "capabilities": {
    "tools": {
      "listChanged": true
    }
  }
}
```